**Steps to deploy the Claude apps gateway?**

Anthropic gives three steps for deploying the Claude apps gateway, its self-hosted control plane for Claude Code:

1. Download the Claude Code CLI binary, which contains the gateway.
2. Point `gateway.yaml` at your OpenID Connect (OIDC) issuer and at your upstream credential, which the gateway holds in order to route inference.
3. Register one OIDC app in your Identity Provider (IdP).

The gateway runs as a single stateless container on Linux, backed by a PostgreSQL database. Rolling it out to client machines is a separate stage that follows deployment.